A training rollout for 30,000 people was underway across PwC at the time of Anthropic's customer Q&A with the firm. According to that Q&A, the firm-wide training initiative grew out of systemized workflows built in Claude Code. The person who built them was Ussama Baggili, the PwC partner who leads the firm's legacy and mainframe modernization work.